**Standard versus vendor-specific instrument settings in ASM**

Instrument settings come in two kinds when data is mapped to the Allotrope Simple Model (ASM). Some are standard, such as flow rate or detector wavelength; others are particular to one vendor, such as a liquid handler's probe or pod, and have no standard ASM term. The instrument-data-to-allotrope skill's Field Classification Guide (bio-research plugin, anthropics/knowledge-work-plugins) sends the first kind to the `device control aggregate document` and the second to the `custom information document`.

```json
"device control document": [{
  "device type": "liquid handler",
  "custom information document": {
    "probe": "2",
    "pod": "Pod1",
    "source labware name": "Inducer",
    "destination labware name": "GRP1"
  }
}]
```